`allowedProviders`, the managed setting (Claude Code v2.1.285 or later) that lists the services a machine may reach Claude through, also affects Cowork in Claude Desktop. Cowork on the user's machine counts as `"anthropic"` when signed in to claude.ai. If the machine's list leaves out `"anthropic"`, Cowork is refused at start. Adding the value lets Cowork start, with a side effect: the list is then open to direct Anthropic sessions as well.